Midway through connecting an airline's bucket in the Claude Console, the developer of a crew-briefing summarizer reaches a step that involves creating cloud resources. She has no login for the airline's cloud account and wonders whether to ask for one.

The setup is the airline's to run. With a customer-held bucket under Enterprise Frontier Safeguards (EFS) on Claude Platform, the vendor registers the bucket and the customer creates it. The Console's **Connect storage** dialog box includes a step named **Create in AWS** for Amazon S3, or **Create in Google Cloud** for Google Cloud Storage. At that step, the developer gives the airline what the step shows, and the airline's cloud team runs the setup.

After the airline confirms that it has done so, she clicks **Test setup**, waiting 10 minutes first if the bucket is on Google Cloud Storage.